What goes into the spans that the Claude API exports to an organization's OpenTelemetry destination depends on the destination's content mode. The choice is between `"metadata_only"` and `"content"`. Details of what each mode puts in the spans are in the OpenTelemetry export guide. In the beta Telemetry Destinations endpoints, the type for this setting is called `BetaTelemetryDestinationContentMode`.